**Q: My Claude Code `PreToolUse` agent hook should reject a call but let Claude try something else. Where do I set `continueOnBlock: true`?**

Nowhere, because agent hooks (`type: "agent"`, experimental) have no `continueOnBlock` field. They already behave the way you want. When an agent hook returns `ok: false`, Claude Code treats it like a prompt hook with `continueOnBlock: true` on the same event.

On `PreToolUse`, the call is denied and the `reason` goes back to Claude as the tool error, so it can adjust. On `PostToolUse`, the `reason` is fed back to Claude. In both cases the turn continues. The field exists for prompt hooks (`type: "prompt"`), where the turn ends by default on those two events.